**Seeing the full impact of a formula error**

One broken reference can spread through several sheets of a workbook, and hunting for the damage tab by tab is the manual alternative. A single view of all the affected cells tells the user how large the problem is before any repair begins. Claude for Excel, Claude's spreadsheet sidebar for paid plans, provides that view. It can also surface errors unprompted: during the HR headcount planning tutorial on Claude Academy, it pointed out #REF! errors nobody had asked about and traced their reach over three sheets.